**We're split across clouds: one workload on Claude Platform on AWS, another on Claude Models on Google Cloud (Anthropic managed). Can the legacy Usage and Cost API cover both?**

Not fully. On Claude Platform on AWS, use the Usage and Cost Analytics API (beta) in place of the Usage and Cost API.

On Claude Models on Google Cloud (Anthropic managed), only half of the legacy API exists for you: the usage endpoint is available and the cost endpoint is not. Cost data on that platform comes from the Usage and Cost Analytics API or from the **Cost** page in the Claude Console. The legacy API's role in your setup is therefore limited to usage figures for the Google Cloud workload.